Diego builds an agent whose tools return large search results, and he had assumed that the per-span size limit on his team's telemetry export touched only chat messages. It covers tool traffic too. The limit appears as `traces.max_content_bytes` in the `anthropic_beta_telemetry_destination` data source of the Anthropic Terraform provider, and it caps the bytes of content that one exported span can contain. For that limit, "content" means model prompts and responses, and tool inputs and outputs. A large tool result therefore counts just as a long prompt does, and the API shortens content beyond the limit before it delivers the span. The value applies once the destination's `traces.content_mode` is `content`, and it is `null` when only the API's maximum applies.